An engineer maintains a customer-support bot that already summarizes its history in a loop: request a summary from Claude, wait, replace the messages. She wants to stop the waiting but fears rewriting all her summary and error code.

Very little has to change. Background compaction, a Claude Platform beta enabled by the `compact-2026-09-04` header on select models, differs from the ordinary compaction loop in two respects. First, the conversation carries on with its full history while the compaction request (the call asking for a summary) runs. Second, the swap is held off until the compaction block, the returned summary, has arrived.

Everything else carries over. Her compaction request keeps its shape, and the block that comes back is the same. The way the bot continues from a summary applies as before, and so does her handling of a missing summary or an error.